`adspirer-social-ads-performance` is the read-only analysis skill in the Adspirer Social Ads plugin for Claude. It analyzes how Meta and TikTok campaigns perform through Adspirer, covering spend, CPA (cost per acquisition), ROAS (return on ad spend), CTR (click-through rate), pacing and period comparisons. The listing says these come with attribution and tracking checks.